A property-management startup has Claude mark tenant maintenance requests as urgent or routine. The developer has labeled examples of both kinds and needs to decide which numbers the test report should carry.

For a classification eval of a Claude app, report these as separate metrics alongside overall accuracy, taking urgent requests as the positives:

- **Precision on the positives:** of the requests marked urgent, the share that really were urgent.
- **Recall on the positives:** of the truly urgent requests, the share that were marked urgent.
- **Specificity on the negatives:** of the routine requests, the share correctly left routine.
- **False-positive rate:** of the routine requests, the share wrongly marked urgent.

A change to the prompt can move these differently, and accuracy alone would hide whether burst pipes are being missed or squeaky doors escalated.